On a wedding-planning site, a Java service drafts seating-card blurbs with Claude. Most blurbs are short, but the couple's welcome note needs more room. The developer looks for a way to raise the token limit on the request he already built and finds no method that changes it.

Request and response objects in the Anthropic Java SDK are immutable, so there are no setters to call. Most of these classes offer a builder plus `toBuilder()`, which turns a finished object back into a builder for producing an altered copy:

```java
MessageCreateParams blurb = MessageCreateParams.builder()
    .maxTokens(1024L)
    .addUserMessage("Write a warm line for table seven")
    .model(Model.CLAUDE_OPUS_5_6)
    .build();

MessageCreateParams longer = blurb.toBuilder()
    .maxTokens(2048L)
    .build();
```

Edits to a builder never reach an object that was built earlier. Here `blurb` still carries 1024 tokens while `longer` carries 2048. Union classes and enum-like classes are the exception, since they have no builder and no `toBuilder()`.